**The simulation field**

`simulation` is the `project.json` field that specifies what Anthropic's Clinical Trial Forecast skill will model. Its `success_definition` is the person's definition, verbatim, if the request in `question.md` gives one; otherwise it is "the trial meets its primary endpoint(s) per the pre-specified analysis". Its `target_description` gives the design, arms, N, primary endpoint and timepoint from the trial's record, in a line. Its `considerations` list 3-8 specific things the parameter sheet must weigh, such as a change of population or dose between phases, or a co-primary endpoint.